An engineering manager at a podcast-production tool has blocked out a month to deploy an Anthropic safeguards program, believing that must be finished before her studio clients can apply for no data retention. She also plans to hold off on all paperwork until then.

Her plan asks for more than Claude Platform requires. To let end customers apply to Anthropic for zero data retention (ZDR), Anthropic must approve the vendor's company for Enterprise Frontier Safeguards, but the company doesn't have to set it up. A company that isn't approved yet applies for Enterprise Frontier Safeguards. The paperwork needn't wait either: the Platform Zero Data Retention terms can be accepted before that approval arrives. Traffic still has to be separated before accepting, unless the vendor uses only a model that Anthropic gave a later date.